A mod in a Claude Code plugin can widen what Claude may do during `claude plugin eval`. Tools such as `Bash`, `Write`, and `Edit` are normally granted to eval cases through `--allow-tools`, but a mod that the plugin contains can allow a tool call that goes beyond such a grant. The exception is a call that Claude Code's built-in guard blocks. Plugin evals require Claude Code v2.1.269 or later.